**Decision Guide: Scoping Claude's Access to Check**

The Check server in the Claude marketplace connects Claude to the Check Payroll API, and its listing puts its size at over 270 tools across 18+ toolsets, meaning groups of related tools. Three controls are described for working with that surface: a separate sandbox endpoint, a read-only mode and per-toolset filtering.

**Is the work a test?** Use the sandbox endpoint, which the listing describes as available for safe testing. It suits a first trial of the payroll and payment tools: `approve_payroll`, `approve_external_payroll`, `bulk_update_payroll_items`, `bulk_delete_payroll_items` and `cancel_payment`.

**Does the task only involve looking at data?** Choose read-only mode. Many listed tools are named for actions that change something. Besides the approvals, bulk edits and payment cancellation above, these include `authorize_employee_partner`, `authorize_integration_partner` and `cancel_implementation`. A task that only reads has no need for them.

**Does the task make changes in one area only?** Apply per-toolset filtering, so that access is limited by toolset and does not span all 18+ of them.

| Situation | Control |
|---|---|
| Trying out a workflow | Sandbox endpoint |
| Viewing without changing | Read-only mode |
| Working in a limited area | Per-toolset filtering |

The Check listing presents read-only mode and per-toolset filtering together as its means of scoped access, while the sandbox is a separate endpoint.